A property management app needs Claude to read two kinds of material: inspection reports saved as PDFs, and short notes that tenants type into a form. The developer has been writing each note to a temporary file just so that it can be sent like the PDFs.

The Anthropic Rust SDK (beta) makes the temporary file unnecessary. `Upload::from_path()` builds an upload from disk and is awaited, while `Upload::from_bytes()` takes in-memory content plus a file name. Both accept `content_type()`.

```rust
// From disk:
let upload = Upload::from_path("report.pdf")
    .await?
    .content_type("application/pdf");
// Or, from memory:
let upload = Upload::from_bytes("Crabs walk sideways.", "notes.txt").content_type("text/plain");

let file = client.files().upload(upload).await?;
let document = DocumentBlockParam::from_file_id(&file.id);
```

`client.files().upload()` sends the upload and returns a file with an ID. `DocumentBlockParam::from_file_id()` turns that ID into a document block for use in a message to Claude.